**Allowing and restricting desktop extensions in Claude Desktop on 3P**

Two separate decisions apply to desktop extensions in Claude Desktop on 3P (third-party deployments): whether they are allowed, and whether they must be signed. The first is made with "Allow desktop extensions", the key `isDesktopExtensionEnabled`. The second is made with "Require signed extensions", the key `isDesktopExtensionSignatureRequired`. An administrator finds this pair under Connectors rather than Capabilities, and both keys have the badge showing that they also work with the Admin Console.